**I asked Claude Code to tidy up my Windows desktop, and it paused for permission when it reached a shortcut. Are shortcuts treated specially?**

They are. On Windows, Claude Code 2.1.341 (December 9, 2026) changed Bash commands to ask first when they write, move or delete shortcuts, meaning `.lnk` files. The same change applied to system files. A cleanup that relocates or removes a desktop shortcut through a Bash command is one of the cases that trigger this question, so the pause you saw is expected behavior. The change was specific to Windows.